A Python developer's launch checklist for a subtitle-translation agent has one unticked line: "Make sure every request opts in to the beta." He searches his code for a header, finds none, and wonders why. The agent is built on Claude Managed Agents, Anthropic's hosted surface for stateful agents, which is in beta and requires the `managed-agents-2026-04-01` beta header.

The Anthropic SDK supplies it for him. The header is set automatically on all calls in these four groups:

```text
client.beta.agents.*
client.beta.environments.*
client.beta.sessions.*
client.beta.vaults.*
```

His code creates an agent, configures an environment and opens sessions through those namespaces, so each of those calls already carries `managed-agents-2026-04-01`. He can tick the line without adding header code to them.